`request.get_data(as_text=True)` and `dict(request.headers)` are the two Flask values passed to `client.beta.webhooks.unwrap()` (Python SDK, beta namespace) to verify a Claude Managed Agents webhook. The call sits in a try block: an exception produces a 400 "invalid signature" response, and a handled event ends in 204.

```python
@app.route("/webhook", methods=["POST"])
def webhook():
    try:
        event = client.beta.webhooks.unwrap(
            request.get_data(as_text=True),
            headers=dict(request.headers),
        )
    except Exception:
        return "invalid signature", 400

    # handle event here
    return "", 204
```